**`token_endpoint_auth_method: private_key_jwt`**

`private_key_jwt` is a value of `oidc.token_endpoint_auth_method` in the Claude apps gateway's `gateway.yaml`. It turns on certificate client authentication, for an identity provider (IdP) that authenticates OAuth clients with a certificate instead of a client secret. Microsoft Entra's certificate credentials are one such case.

```yaml
oidc:
  token_endpoint_auth_method: private_key_jwt
```

The gateway server needs Claude Code v2.1.284 or later. Omit `client_secret`: the gateway refuses to start when one is set together with `private_key_jwt`.